Every message in a fitness-coaching app goes to Claude Sonnet 5.6 together with the same set of actions from a hosted workout-log service. The developer already marks other repeated parts of the prompt for reuse and wonders whether this block of actions can carry a marker too.

It can. The workout log is attached through the MCP connector, the beta Messages API feature for remote Model Context Protocol (MCP) servers. The server's tools are configured by an entry of type `mcp_toolset` in the `tools` array, and that entry accepts an optional `cache_control` object. The object sets a prompt caching cache breakpoint for that toolset. It is a field of the toolset itself, placed beside `type` and `mcp_server_name`. The per-tool objects in `default_config` and `configs` take `enabled` and `defer_loading`, and the server definition in `mcp_servers` holds connection details such as the URL.